A trailing underscore and three different capitalizations can trip up anyone who reads agent code for the Claude Managed Agents beta in several languages. The system prompt field gains the underscore in Ruby, as `system_`. The MCP server list is `MCPServers` in Go, `McpServers` in C#, and `mcpServers` in both PHP and Java. Initial capitals mark Go and C# code, for example `Multiagent`, `Skills`, `Tools`, `System`, `Model` and `Name`.